Seeing `PreToolUse` as the `tool_name` of a progress message in a TypeScript Agent SDK stream does not mean that a tool by that name is running. From Agent SDK v0.3.323 onward, a long-running hook can be what sends a heartbeat (a `tool_progress` message with `heartbeat: true`), and it puts the hook event name in `tool_name`. These hook heartbeats are recognized by a `tool_use_id` that begins with `hook-`.

```typescript
if (
  message.type === "tool_progress" &&
  message.heartbeat &&
  message.tool_use_id.startsWith("hook-")
) {
  console.log(`Waiting on a ${message.tool_name} hook`);
}
```